In an amateur football league's standings app, the instruction file for Claude has to point at a bundled script, `tiebreak.py`. The developer has paused on the path, assuming it must wait for the ID that the upload returns.

There is no need to wait. The bundle is a custom Agent Skill, and when a Messages API request lists it in `container`, its files are copied into the code execution container at `/skills/{skill-name}/`. The directory takes the Skill's name and not its `skill_01...` ID. For a custom Skill, that is the `name` in `SKILL.md`, so `name: league-standings` puts a script from the top of the bundle here:

```text
/skills/league-standings/tiebreak.py
```

Anthropic's pre-built Skills follow the same pattern, with the PowerPoint Skill at `/skills/pptx/`. The `skill_01...` ID belongs in the request's `skill_id` field.